A junior lawyer at a university pastes two paragraphs of a new rule from a newsletter and asks for a comparison with campus policies. The excerpt refers to definitions it doesn't include, and she assumes the blanks will be filled in for her.

The policy-diff skill, from the regulatory-legal plugin in Anthropic's claude-for-legal repository, forbids doing that quietly. Under its "No silent supplement" rule, when the text is partial or ambiguous and the fuller rule isn't available from the indexed source, Claude is told to stop and ask, not to draw on web search or model knowledge unasked. It should state what it has and what is missing, then offer four options: paste the full text, point to the primary source, search the web with results tagged `[web search — verify]` and checked against the issuing authority, or stop. The reason given is that a lawyer decides whether to accept lower-confidence sources.